**What a Messages API call needs before it can use a tunneled server**

Pointing a Messages API request at a private Model Context Protocol (MCP) server behind a tunnel takes more than the server URL, because the request must also opt in to a beta. MCP tunnels on Claude Platform (research preview) accept three alternatives, of which a single one is enough: `mcp-client-2025-11-20`, `mcp-client-2026-09-15` or `mcp-client-2026-11-21`. This Python SDK call picks the last:

```python
client = anthropic.Anthropic()

response = client.beta.messages.create(
    model="claude-opus-5-6",
    max_tokens=1000,
    messages=[{"role": "user", "content": "Say hello through the tunnel."}],
    mcp_servers=[
        {
            "type": "url",
            "url": "https://echo.YOUR_TUNNEL_DOMAIN_HERE/mcp",
            "name": "echo",
        }
    ],
    tools=[{"type": "mcp_toolset", "mcp_server_name": "echo"}],
    betas=["mcp-client-2026-11-21"],
)
```